**Two ways to sign in to a remote tool**

Wanjiru, a mobile developer, has pointed Claude Code at a hosted service that expects her to log in with her account. She has no token to paste anywhere and can't see where the login is supposed to happen.

The service is a remote MCP server, an external tool that Claude Code reaches through the Model Context Protocol. For an HTTP or SSE server that uses OAuth 2.0, Claude Code offers two entry points. Inside an interactive session she runs `/mcp`. From her shell she runs the login command with the server's name:

```bash
claude mcp login <name>
```

Two exceptions may apply to her. Some servers need pre-configured credentials before sign-in works. Some Anthropic-hosted connectors are connected on claude.ai instead of through either of these commands.